**Before and after: an Anthropic CMEK key policy with and without the workspace condition**

An AWS KMS key used as a customer-managed encryption key (CMEK) for Claude Platform can run under either of two policies. Adding a condition that names the permitted workspaces is optional, and this comparison shows what it changes.

| | Policy from CMEK setup | Policy with the workspace condition |
|---|---|---|
| Workspaces that can use the key | Every workspace in the Anthropic organization | Only the workspaces listed |
| A workspace that isn't named | Can use the key | Can't use the key |
| Workspace list | None | Must include each workspace that uses the key |

Moving from the left column to the right means swapping one statement. Find the statement whose `Sid` is `AllowAnthropicCMEKCrypto` and replace it with the conditioned version, which carries this block:

```json
"Condition": {
  "StringEquals": {
    "kms:EncryptionContext:anthropic:org_uuid": ["<ORGANIZATION_UUID>"]
  },
  "StringEqualsIfExists": {
    "kms:EncryptionContext:anthropic:compartment_uuid": ["<COMPARTMENT_UUID>"]
  }
}
```

The first array takes your Anthropic organization ID. The second takes compartment IDs, the values that identify workspaces to the key policy, with one entry per workspace that uses the key. A key shared by three workspaces therefore has three strings in that array.

One exception applies to the swap. If the key already protects data, replacing `AllowAnthropicCMEKCrypto` is not sufficient, because such a key needs one more statement in its policy.